A clinic where someone was treated may be missing from the list of health systems found automatically while connecting records to Claude. To fill the gap, the user can search by clinic or health system name, pick from results that put the nearest matches first, and sign in. Every additional provider needs its own login, and the user can keep going until the list is complete. In the HealthEx connector setup, offered to US users on Pro, Max, and Ultra plans, this option is called Add a Provider.